Billing for Resumable Messages follows the requests that make up a turn. In this beta feature, a paused turn continues through additional requests, and the API charges for every one of them that it serves, including retries. The rates are those that model pricing lists for the model in use. Customers who reach Claude through a cloud platform look up their rates under cloud platform pricing.